**Writing a runbook for "someone broke the Claude IP allowlist." What recovery paths exist?**

List two, with support as the fallback.

First, any credential that can replace the list through the Admin API (beta IP allowlist endpoints) can fix it from an address that's still on it.

Second, people who manage the allowlist, such as admins or owners, can use the settings page. While the allowlist is on, `enforcement.admin_access.type` in the response to `GET /v1/organizations/ip_allowlist` shows where from. With `any_address`, they can open it from any address, if the page is available to your organization; test that from outside the list before relying on it. With `listed_addresses_only`, they need an address on the list.

If neither path works, contact Anthropic support.